# Five RFQ formats compared

The customer-inquiry-intake skill in Anthropic's Claude for Manufacturing plugin gives Claude separate instructions for each way a request for quotation (RFQ) can reach a plant's estimator. The table compares them.

| Format | What is particular about it | Instruction to Claude |
|---|---|---|
| PDF drawing package sent by email | Commercial terms are often in the email body, and technical content is in the attachments | Treat the email body as an input, not as a covering note |
| Spreadsheet of line items with no drawings | The column headers are the customer's own | Extract what is there, and do not invent drawings that did not arrive |
| Customer portal export | The field names are the portal's, in an unfamiliar order | Extract into the intake form anyway, and note the generation timestamp |
| Phone photo of a marked-up print | The requirement arrives as a photograph | Extract what is visible, and mark the line for human review |
| Forwarded email thread | The requirement may be in the fourth message down | Read the thread, and cite the message each field came from |

Two of the rows involve time. The skill gives two reasons for noting a portal export's timestamp: an export pulled a week ago may no longer match what the portal says today, and the response deadline is usually counted from the portal's date instead of the day the file arrived. In a forwarded thread, Claude is told not to take the latest message as the requirement just because it is the latest.